**I'm new to this. When I send an organization invite through the Claude API, does my key go inside the JSON next to the email address?**

No, the key travels in a header. The standard example request for the Claude API's Create Invite endpoint (POST `/v1/organizations/invites`) passes it as a bearer token, meaning the word `Bearer` followed by the key in the `Authorization` header:

```bash
-H "Authorization: Bearer $ANTHROPIC_API_KEY"
```

Here `$ANTHROPIC_API_KEY` is a shell variable holding your key. The JSON body carries the invite details: `email`, `role` and optionally `rbac_group_ids`. In a Claude Enterprise organization, scopes matter for some requests. Inviting with the `managed` role requires `write:rbac_groups` in addition to `write:members`, and a non-empty `rbac_group_ids` array requires the key to carry `write:rbac_groups`.